**Granting `sts:GetWebIdentityToken` on `"*"` for Claude Platform on AWS feels broad. Can I narrow it?**

Yes, with conditions. Leave the resource as `"*"` and allow the action only when the Claude Platform on AWS gateway makes the call and names one of Anthropic's two token audiences. The `AnthropicFullAccess`, `AnthropicLimitedAccess` and `AnthropicReadOnlyAccess` managed policies restrict it this way.

```json
{
  "Effect": "Allow",
  "Action": "sts:GetWebIdentityToken",
  "Resource": "*",
  "Condition": {
    "ForAnyValue:StringEquals": {
      "sts:IdentityTokenAudience": [
        "https://api.anthropic.com",
        "https://platform.claude.com"
      ]
    },
    "StringEquals": {
      "aws:CalledViaLast": "aws-external-anthropic.amazonaws.com"
    }
  }
}
```

The `sts:IdentityTokenAudience` condition limits the audience, and `aws:CalledViaLast` ties the call to the gateway. Your custom policy must still grant `sts:TagGetWebIdentityToken` as well.